**The Windows message pump and the Zoom Video SDK**

A Windows message pump is a loop that processes Windows messages, and every Windows application using the Zoom Video SDK must process them. The SDK delivers callbacks such as `onSessionJoin()` and `onError()` through those messages. Without a pump, `joinSession()` appears to succeed while the callbacks never fire. The video-sdk/windows skill in the partner-built Zoom plugin for Claude ranks this as the #1 issue causing session joins to hang.